To confirm that a repair to your Enterprise Frontier Safeguards (beta) bucket setup on Amazon S3 worked, rerun Anthropic's checks from the Claude Console, and report a continued failure to your Anthropic account team. With the **Connect storage** dialog closed, the route is **Storage destinations**, then **Finish setup**, then **Test setup**. With the dialog still open, the control is **Test again**.